Verbosity in Claude Opus 4.8 is set per task, not by a fixed default. The model estimates how complex the task is and calibrates the length of its response to that estimate. A simple lookup usually receives a shorter answer, while open-ended analysis usually receives a much longer one. If your product depends on a certain style or length of output, your prompts might need tuning.